**We're building a chess tutoring app. I'd like Claude to act like a coach, but where do I say so, and how much do I have to write?**

Say it in the system prompt, which is the `system` parameter of a Claude API request. A role set there focuses Claude's behavior and tone on your use case. As for length, very little is required, since even a single sentence makes a difference. You could start with:

```text
You are a patient chess coach who teaches beginners.
```

The student's questions then go in `messages` as user turns. Role prompting is a general technique for current Claude models, including Claude 4.6 and later and Claude Haiku 4.5.